Reranking is a two-stage retrieval approach for retrieval augmented generation (RAG), as the Claude Cookbook guide "Enhancing RAG with contextual retrieval" (September 13, 2024) describes it. Stage 1, broad retrieval, fetches more candidate chunks than are needed, for example 100. Stage 2, precise selection, has a specialized reranking model score those candidates and keeps only the top-k, meaning the k most relevant ones.